**Multiple entries, tenant ID, and the 48-label cap**

An organization that has more than one local Microsoft 365 connector entry in Claude Desktop must repeat its blocked labels in every entry, since one entry's labels don't apply to another. Each list can name at most 48 Microsoft Purview sensitivity labels. Any entry that uses `common`, `organizations`, or `consumers` as its `tenantId` has to switch to the tenant's GUID to carry a list. These rules govern the `sensitivityLabels` field in `managedMcpServers`.